**The `thinking-display-updates-2026-08-18` beta header**

`thinking-display-updates-2026-08-18` is the Claude API beta header for progress notes from thinking. In this beta, setting `thinking.display` to `updates` returns the short progress notes Claude writes between tool calls, so an application's users have something to read while an agent works. Anthropic published the header in its Claude changelog on September 1, 2026, next to the headers for two other long-conversation betas.

```
thinking-display-updates-2026-08-18
```